A patent agent has found a collection of community add-ons that she trusts and wants her legal assistant tool to accept it. She also wants to drop one collection she never uses. In the Legal Builder Hub plugin from Anthropic's claude-for-legal repository, both changes go through the allowlist, the file declaring which registries (GitHub collections of skills), publishers and MCP connectors community skills may use.

She can edit either of two files. One is `references/allowlist-default.yaml` in the repo. The other is her per-install allowlist:

```
~/.claude/plugins/config/claude-for-legal/legal-builder-hub/allowlist.yaml
```

Editing lets her add registries, remove them, or switch between modes. The default `permissive` mode warns on anything off-list, while `restrictive` mode refuses it. For adding a registry, she can also run `/legal-builder-hub:registry-browser`.